Gerald administers the tenant for a state government with a dozen departments. He wants to maintain one central list of the systems that Claude links to, because departments keep asking his help desk about setups he has never seen.

Claude for Government offers this choice when he adds a connector, a link between Claude and a service's Model Context Protocol (MCP) server, on the tenant Config page. He goes to **Settings > Config**, opens the **Connectors** card and clicks **Add connector**. On the tenant page, he first chooses whether organizations **May set their own value** or **Must use this value**. Gerald picks **Must use this value**, which stops organizations and groups from adding connectors or replacing his. The setting is broader than protecting one entry: a department that wants to link its own tool cannot add it. An administrator who wants departments to add their own picks **May set their own value**.